`BedrockBackend.fromEnv()` produces the backend that makes an Anthropic Java SDK client talk to Amazon Bedrock. It is imported from `com.anthropic.bedrock.backends.BedrockBackend` and passed to the builder's `backend` method. After that, `client.messages().create(params)` sends requests, and the params name a Bedrock model ID, here the one for Claude Opus 4.6.

```java
AnthropicClient client = AnthropicOkHttpClient.builder()
    .backend(BedrockBackend.fromEnv())
    .build();

MessageCreateParams params = MessageCreateParams.builder()
    .model("global.anthropic.claude-opus-4-6-v1")
    .maxTokens(1024L)
    .addUserMessage("Name three rivers in Portugal.")
    .build();

Message response = client.messages().create(params);
```